**A project under Projects that the user didn't create**

Users of Claude Desktop on third-party platforms (3P) may find a project under **Projects** that their administrator prepared. It is the user's own copy, kept on their device, and every other user has a separate copy. Whenever the user runs a task inside it, Claude receives the instructions that belong to the project. Such projects come from entries in the `managedProjects` configuration key, which is available from Claude Desktop 20.10192.0 on.